Dispatchers at a towing company watch an agent work out which truck to send. Their page asks the server for news every few seconds, and updates arrive in jumps. The backend also has to hand back GPS lookups that the agent requested.

Claude Managed Agents (beta) separates the two directions. For reading, StreamEvents delivers a session's events over SSE (server-sent events) and can replace the timer that polls ListEvents. For writing, SendEvents carries tool results and user messages:

```http
GET /v1/sessions/{session_id}/events/stream
GET /v1/sessions/{session_id}/events
POST /v1/sessions/{session_id}/events
```

These lines are StreamEvents, the paginated ListEvents and SendEvents, all with `anthropic-beta: managed-agents-2026-04-01`. The GPS result goes through the `POST`. In Go, the streaming method is `client.Beta.Sessions.Events.StreamEvents` (not `Stream`); Python and TypeScript use `client.beta.sessions.events.stream`.